When the business side of an investment firm asks questions about fund documents, counsel can have Claude draft the answers and then check them themselves. Counsel also ask Claude to review side letters as well as trading and deal agreements. This account of how in-house lawyers use Claude comes from Anthropic's guide titled "The AI investment firm".